A student restarts a chat demo after a break, and now buttons seem to do nothing and the live reply feed never connects.

The setup guide for the assistant-ui × Claude Managed Agents quickstart (anthropics/claude-quickstarts) warns about this pattern. `next dev` will start beside a leftover server, and two servers on port 3000 split traffic silently. Clicks appear dead, or the SSE tail, the open connection that streams session events to the browser, never attaches.

To check, list what is listening on the port. It should print exactly one process ID:

```bash
lsof -ti:3000 -sTCP:LISTEN
```

To kill the strays:

```bash
lsof -ti:3000 -sTCP:LISTEN | xargs kill
```

Keep the `-sTCP:LISTEN` flag in both commands. Without it, lsof also matches unrelated processes.